Import from claude.ai is enabled in Claude Desktop on third-party (3P) by `claudeAiImport` with `enabled` set to `true`. It needs the firewall to allow `claude.ai`, `assets-proxy.anthropic.com`, `captcha.claudeusercontent.com`, `hcaptcha.com`, `*.hcaptcha.com`, `challenges.cloudflare.com`, `api.anthropic.com`, and `storage.googleapis.com`. If users sign in to claude.ai with single sign-on, it also needs `api.workos.com`, `auth.workos.com`, and `sso.claude.com`. Allow these hosts even when the in-app **Egress** allowlist doesn't show them.